One container or pod per session is how an agent's shell gets isolated in self-hosted Claude Managed Agents. The boundary has to come from outside, since the worker (the program that executes the agent's tools) hands `bash` its own permissions and network access without confining it. Two setups arrange this for you by giving every session's worker a container or pod that is its own: the Docker Compose stack and the Helm chart named `cma-sandboxes`.